**Claude in Chrome: reporting issues**

Claude in Chrome has three routes for feedback. In the side panel, users can give a thumbs up or thumbs down on Claude's responses. If Claude behaves unexpectedly, they can report suspected prompt injection. For technical issues or account problems, they can contact Support. This feedback shapes how Anthropic improves Claude's browser capabilities and safety measures.